Toffu's read-only tools let Claude look at a company's marketing data without altering it. The Claude marketplace listing for the Toffu plugin names them as follows:

```
get_account_context
query_campaign_performance
list_entities
list_campaigns / list_ad_sets / list_ads
api_request
creative_report
account_health
get_task_result
```

The `api_request` tool is limited to reads, and any write sent through it is refused. Changes to an ad account go through a separate group of Toffu tools, the `propose_*` and apply tools.